**Why a thread's reminders still wait after a pause**

An undelivered message can hold up reminders in a Cowork thread. Claude's own reminders there stay on hold until the user sends the message again, removes it, or writes something new, and a user-requested reminder is delayed a day. The project points out such messages so they can be resent. Messages sent from the project's page are different, because they reach Claude when the user chooses **Resume** after **Pause project**. Both controls exist in Claude Desktop with an organization's own model provider and the project coordinator on.